Members of an astronomy club stack photos of three nebulae at once through an assistant on `claude-opus-5-6`. Each job's first reply includes early numbers, such as "Noise level: good", and the assistant sometimes declares an image ready too soon.

The jobs use async tools on the Claude Messages API, where a first `tool_result` with `status: "running"` marks a call as unfinished. Content there that reads like a final outcome can lead Claude to treat the call as finished. Keep that first result short and send the work's output in late results, which are further `tool_result` blocks with the same `tool_use_id`.

With several calls running, repeat the job ID in each late result, which can help Claude tell which call the output belongs to. These two blocks go in separate messages, with a response from Claude between them:

```json
{ "type": "tool_result", "tool_use_id": "toolu_01", "status": "running", "content": "Job stack-2 is still running." }
```

```json
{ "type": "tool_result", "tool_use_id": "toolu_01", "content": "Job stack-2: 80 frames stacked." }
```